**Prompt injection: definition and the role of settings**

In Claude Managed Agents (beta), the term prompt injection covers hidden instructions that sit in content an agent reads and steer what it does. Claude is inherently resilient to it. That resilience is model behavior, however, and model behavior is not a security control. The job of the deployment's security settings is to limit the effect in the case where an attempt succeeds.